**The `step_up_` activity types**

`step_up_authentication_succeeded` is a Claude Compliance API activity type meaning that a user completed an additional identity check, known as step-up authentication, to confirm a sensitive action. `step_up_authentication_failed` means that such a check failed. Two related types concern the passkey used for confirming sensitive actions: `step_up_credential_enrolled` when a user enrolls it on their account, and `step_up_credential_revoked` when it is removed from the account. The four types can be selected with `activity_types[]` on `GET /v1/compliance/activities`.

```
GET /v1/compliance/activities?activity_types[]=step_up_authentication_failed
```